Raising or lowering effort right after an ordinary assistant reply is possible in the Claude Messages API, even though a system message with text would get a 400 error in that spot. The entry must leave `content` empty, set only `output_config.effort`, use `role: "system"`, and come after all previously sent messages. Adding a text-bearing system message next to it changes the outcome, since adjacent `system` messages are assessed as one group under the stricter rule for content. This beta entry is an effort-only system message, and on its own it can follow any turn.